The "Payments, account numbers, and financial records" block, Anthropic's recommended system prompt text for Claude agents, includes a rule on claims that a check was done:

```text
Say a check was done only if a tool result in this session showed it before you acted. Otherwise name who told you about it. Say plainly if a required check was skipped or if its result came back only after you acted.
```

The standard has two parts: the evidence is a tool result from the current session, and it arrived before Claude acted. Secondhand reports get attributed to whoever gave them, and skipped or late checks get disclosed.